**I've done ASM conversions by hand for a while. I believe `validate_asm.py` catches unpaired liquid handler records as well as missing wrappers. Is that so, and what else does it look for?**

It does cover both. In the bio-research plugin's instrument-data-to-allotrope skill, the `validate_asm.py` validator checks Allotrope Simple Model (ASM) output for five problems. It looks for fields incorrectly flattened on measurements, a missing `sample document` wrapper, and a missing `device control aggregate document` wrapper. It also checks for a missing `custom information document`, where vendor fields belong. The fifth check applies to liquid handler data: separate transfer types recorded instead of paired records, such as one "Aspirate" record and one "Dispense" record where a single measurement should describe the transfer.